What if you have no chance to resize an image before it goes to Claude, because another system that you cannot change produces it? Let the Claude API resize it, compute the size of the image Claude processed from the upload's pixel width and height, and map each returned point back. This is the coordinate rescaling approach, meant for cases where pre-resizing isn't available. PDF uploads can't use it: their pages are rasterized server-side at dimensions you don't control. For PDF content, rasterize the pages yourself and pre-resize them.